At a real-estate listings company, a colleague hands a developer a file of Access Transparency events exported last spring and asks whether those records still match what Anthropic logged. The developer would like to answer without disturbing the scheduled verification job's saved progress.

`axt-verify`, Anthropic's open-source verifier for the Access Transparency transparency log (beta), has a command for this. `axt-verify events FILE` verifies events already in hand, such as an auditor's sample or an organization's own export. It proves that each event in the file is still committed in the log under the current checkpoint, the latest signed statement covering all entries. It does not read the Activity Feed, and it does not touch the state file.

A second narrow command, `axt-verify checkpoint`, suits a different question. It performs only the checkpoint and append-only steps, checking the signature and origin line and proving that the log extends the saved checkpoint.